**Questions and Answers: The Zoom Plugin's Cobrowse Runbook**

The partner-built Zoom plugin in the anthropics/knowledge-work-plugins repository has a preflight runbook for Zoom Cobrowse integrations.

*Does a skill have to include a runbook like this one?*
No. The runbook describes itself as a recommended operational convention rather than a required skill file. `SKILL.md` is the standard agent-skill entrypoint, and it doubles as a navigation convention for larger skill docs.

*How can Cobrowse be distributed?*
There are two patterns. The CDN path combines the customer SDK with an agent desk iframe hosted by Zoom. The npm path is a custom integration, and custom PIN control on it requires BYOP mode. Flow mismatches happen when the npm agent integration is used without BYOP expectations.

*Is HTTPS always required?*
It is required except for loopback and local development.

*Which other browser and security settings matter?*
CSP/CORS (Content Security Policy and cross-origin resource sharing) must allow Zoom domains. Reconnect behavior can also be affected by third-party cookie and privacy settings.

*What should be checked when refreshing the page ends the session?*
The runbook's fast decision tree names the reconnection window, along with browser privacy and cookies.

*And when only the production deployment fails?*
For an integration that works locally but fails in production, the tree lists three things to check: HTTPS, CSP/CORS and reverse proxy pathing.